**Retiring the number-copying script**

For a football statistics site, a shell script reads each agent's new version number after an apply and pastes it into other Terraform files. It's often forgotten.

The Anthropic Terraform provider handles this when a reference uses the agent's `version` attribute. In a `predefined_agents` list, which names the agents available as subagents or to workflows, this entry is updated by any apply that changes the researcher:

```hcl
multiagent = { multiagent_20261001 = {
  subagents = { enabled = { predefined_agents = [
    { agent = { id = anthropic_beta_agent.researcher.id, version = anthropic_beta_agent.researcher.version } }
  ] } }
} }
```

An `anthropic_beta_deployment` works the same way. With the following argument, an apply that changes the reporter also moves the deployment to the new version:

```hcl
agent = { agent = { id = anthropic_beta_agent.reporter.id, version = anthropic_beta_agent.reporter.version } }
```

Both references then stay current without the script.